**Self-hosted sandboxes (Claude Managed Agents, beta)**

Self-hosted sandboxes are a beta feature of Claude Managed Agents that relocates an agent's tool execution. Tool calls no longer run in Anthropic-managed cloud sandboxes; they run on infrastructure you control, so tool execution, files, and network egress stay with you. Anthropic continues to run the agent itself. The feature is narrower than self-hosted Claude Managed Agents, a separate offering in which the entire Managed Agents service, and not just the sandboxes, runs on your own infrastructure.